A consulting partner with the Owner role on Claude Enterprise told Claude, company-wide, to "be professional." She had a particular register in mind, with no slang and no emojis, but those two words never say so. The fix is to rewrite her organization instructions, the custom instructions Claude follows for everyone in a Team or Enterprise organization in chat, Claude Cowork, and Claude Code. They should give concrete direction in place of vague guidance. A better version reads: "Respond in formal English. Don't use contractions, slang, or emojis." Each part names something she can check in a reply. She replaces the text in the Organization instructions section, clicks "Save changes," allows up to an hour for the change to take effect, and tests it in a new conversation.